Comparing a rewritten prompt file with its previous draft is a matter of two counts and one subtraction. Send the earlier text to the Claude API and note its `input_tokens`, send the revised text and note that figure as well, then subtract. The work is split this way because the `count_tokens` endpoint (`POST /v1/messages/count_tokens`) is stateless and each version has to be counted separately. Use the inference model's ID, such as `claude-opus-5-6`, in both requests.